**Q: While debugging I leave a Zoom authorization code sitting for a while before I use it, and then it fails. I thought it stayed good until it was used. No?**

No. Zoom OAuth authorization codes have an expiration time of 5 minutes, according to the error reference in the Zoom plugin, a partner-built Claude plugin for Zoom integrations. An expired code produces error 4733, with the message "Code is expired", and the fix is to regenerate the authorization code.

A neighboring error, 4734, has the message "Invalid authorization code." and means that the code is invalid. Its fix is the same: regenerate the authorization code. After a pause longer than 5 minutes, get a fresh code before continuing.